**Can we write our Claude monitoring rules in plain English instead of regex?**

*I'm on a small security team and none of us enjoys maintaining pattern-matching rules. Is there a tool that can check our Claude Enterprise activity against policies we describe in ordinary sentences?*

Lumia Security does this. Its integration uses the Claude Compliance API, the interface that lets security platforms monitor Claude activity, to analyze Claude Enterprise conversations, files, and session transcripts against your organization's own policies written in natural language. It detects sensitive-data exposure, risky behavior, and policy violations, which supports security investigations and compliance oversight. Check the release status before you plan around it: the Lumia integration is available in beta, and general availability is planned for December 2026.